**I've built ad review systems before, and looking at the image alone is never enough. Does the sample ad policy in the claude-cookbooks moderation example also use campaign metadata, and what happens when the age field is blank?**

It does. The fictional Northwind Media Network policy in Anthropic's claude-cookbooks repository has clauses about what a creative shows or says, such as text, logos and people depicted, and clauses about campaign context: minimum-age targeting, region, channel and account type. Gambling creatives running in New Jersey must display 1-800-GAMBLER, alcohol and gambling creatives may not run in email, and financial-services ads from self-serve advertisers are always flagged for manual review. For missing data, clause 4.1 sets a default. An unset minimum age is treated as reaching all ages, so restricted categories (alcohol, gambling, weight loss, financial services) are rejected regardless of creative content.